On his first morning with the partner-built Zoom plugin for Claude, an office manager tries to look up last week's staff meeting. The call fails at once with code `-32001` and the message `Access token is required`.

The plugin's Zoom MCP Server error reference explains this message: the Authorization header is missing because the bundled connector has no token to send. The fix has two parts. First he sets the environment variable `ZOOM_MCP_ACCESS_TOKEN`, in the form the plugin's README shows:

```bash
export ZOOM_MCP_ACCESS_TOKEN="your_zoom_user_oauth_access_token"
```

Then he restarts Claude Code or re-enables the plugin. The message text matters here, because `-32001` is also used for `Invalid access token`, which has a different cause and a different fix.